An "Invalid token" response that appears when a Zoom REST API call passes a userId is a sign to check the app type. If the app authenticates with User OAuth, it is required to send `me`. For apps on Server-to-Server OAuth, often shortened to S2S, the rule is reversed and that keyword must not be used. The Zoom plugin's `build-zoom-rest-api-app` skill, in `anthropics/knowledge-work-plugins`, lists this app-type difference in the `me` keyword among its key learnings.